**bcrypt in the sample `AuthSystem`**

The sample `AuthSystem` class in Anthropic's guide "Scaling agentic coding across your organization" uses the `bcrypt` library for passwords. It hashes in two places, when a user registers and when a user resets a password, with the same call pattern. At login, its `_verify_password` helper checks the submitted password against the stored hash.

```python
# register
password_hash = bcrypt.hashpw(password.encode('utf-8'), bcrypt.gensalt()).decode('utf-8')

# _verify_password
return bcrypt.checkpw(password.encode('utf-8'), password_hash.encode('utf-8'))
```